**LinkSquares: Contract Work Inside Claude**

LinkSquares is a plugin offered on the Claude marketplace, with its listing at claude.com/marketplace/plugins/linksquares. The listing summarizes it in one line: "Automate legal intake and contract intelligence — create agreements, manage legal requests, and search your contract data directly from Claude." That line names three activities, which are creating agreements, handling legal requests and searching contract data, and it places all three within Claude.

The fuller description says that LinkSquares brings contract lifecycle management and contract intelligence into Claude. In the listing's terms, this means that a user can create agreements, manage legal requests, search the contract repository and take action on legal work without switching applications.

Legal teams and business teams are the stated audience. The listing calls the plugin purpose-built for both groups and claims that it helps them move work forward faster "with trusted contract data and AI-powered workflows, directly within Claude."

Legal requests show up clearly in the plugin's tools, the named operations that it makes available in Claude. Four tools carry the term in their names:

- `list_legal_requests`
- `show_legal_request`
- `legal_request_action`
- `legal_request_comment`

Two of these names begin with a verb, list or show, and the other two begin with `legal_request` and end in action or comment. Only `list_legal_requests` uses the plural form.